The optional `[examples]` dependency group in the Claude Agent SDK for Python repository enables the unit tests for the S3, Redis and Postgres `SessionStore` reference adapters:

```bash
pip install -e '.[dev,examples]'
pytest tests/test_example_s3_session_store.py \
       tests/test_example_redis_session_store.py \
       tests/test_example_postgres_session_store.py -v
```

These tests use `importorskip`, so they skip when the group isn't installed and default CI is unaffected. S3 is mocked in-process with `moto` and Redis with `fakeredis`, while Postgres is live-only. The live end-to-end suites for all three backends skip unless the corresponding `SESSION_STORE_*` environment variables are set.